`AnalyticsPluginActivity` is the object in the Claude organization Analytics API that holds per-plugin install and invocation activity for a given day. Its rows can be split by a grouping dimension:

```
group_by[]=user_id
group_by[]=rbac_group_id
group_by[]=product
```

With one of these, each row represents a single cut: (plugin, user), (plugin, group) or (plugin, product). The flat `user_id`, `rbac_group_id` or `product` key on the row carries the cut, and the row's counts are scoped to it.